**Skill activation in Agent Skills**

Activation delivers an Agent Skill's full instructions into the conversation context once the model or the user selects that skill. It is tier 2 of progressive disclosure, the staged loading strategy that begins with a catalog of skill names and descriptions and ends with resources loaded on demand. In most implementations the model's own judgment drives activation: it reads the catalog, decides a skill is relevant to the current task, and loads it. Trigger matching or keyword detection on the harness side is not what most implementations build.